Twenty-two percentage points separate 71 percent accuracy from 93 percent accuracy, and that is the improvement shown for one approach to classifying with Claude. The approach fits cases where support requests vary so widely that one prompt cannot easily hold enough examples. Instead of a fixed set, each query gets the examples most relevant to it, drawn from a dataset. The technique is similarity search with a vector database, and the classification recipe (https://platform.claude.com/cookbook/capabilities-classification-guide) outlines it in detail.